Changing an earlier turn in application code carries a risk on Claude models with preserved thinking: each assistant turn that follows the change can have its thinking blocks invalidated. Letting the Claude API do the trimming avoids that outcome, because on those models thinking blocks are never invalidated by context management that runs on the server. One such mechanism is context editing, offered in beta under the header `context-management-2025-06-27`.